A research analyst at a small advisory firm already uses Claude to draft notes, and she wants her fund work to rest on Morningstar's own numbers and research. She wonders whether the two can be connected.

The Morningstar plugin is the listing she is looking for. It appears in the Claude plugin marketplace on claude.com, at https://claude.com/marketplace/plugins/morningstar. According to the listing, the plugin enables financial analysis using Morningstar's proprietary data and research, and it does so through the Morningstar MCP server. That server is the channel by which Morningstar's data and research reach the analysis.

To get started, the analyst opens the Morningstar listing in the marketplace and selects "Add to Claude", a link that opens in a new tab.